**Four mistaken beliefs about federated credentials on Claude Platform**

Teams that adopt Workload Identity Federation (WIF), which exchanges an identity provider's JWT for a short-lived Anthropic token, can lose time to the assumptions below.

**"An empty `ANTHROPIC_API_KEY` is the same as none."** A variable that holds an empty string can still occupy its slot in the Anthropic SDK's credential precedence chain. `ANTHROPIC_API_KEY` and `ANTHROPIC_AUTH_TOKEN` override federation entirely, so a migration from API keys has to unset them.

```bash
export ANTHROPIC_API_KEY=""   # can still occupy the slot
unset ANTHROPIC_API_KEY       # removes it
```

**"So an exported key beats every profile."** It outranks `ANTHROPIC_PROFILE` in the SDK's order, but the `ant` CLI's `--profile` flag does not follow that order. On the latest version of `ant`, an API request that uses a profile passed by this flag ignores `ANTHROPIC_API_KEY`, `ANTHROPIC_AUTH_TOKEN` and `ANTHROPIC_BASE_URL`.

**"Environment variables override the profile file."** A profile is a named configuration file, and whatever it sets explicitly is kept. Variables only complete the fields that a loaded profile omits. `ANTHROPIC_WORKSPACE_ID`, for instance, supplies `workspace_id` solely when the active profile has no value for it.

**"`ANTHROPIC_SERVICE_ACCOUNT_ID` chooses who the token acts as."** That choice belongs to the federation rule, which has a target service account. The variable is optional, as is the matching `service_account_id` field in the `POST /v1/oauth/token` body. When either is supplied, the `svac_...` ID has to be that of the rule's target account.